Eight patterns for integrating Zoom Phone are collected in one scenarios file. They cover calling from a CRM (customer relationship management) sidebar through Smart Embed, click-to-call from a lead table, automated SMS follow-up, a pipeline for call dispositions and notes, a real-time dashboard for supervisors, modernizing call history, automating call handling administration, and a journey that blends Phone with Contact Center. The list is `high-level-scenarios.md`, part of the Zoom Phone skill in the partner-built Zoom plugin for Claude, which Anthropic's `anthropics/knowledge-work-plugins` repository on GitHub hosts.